`piiMask` is the Zoom Cobrowse SDK settings object that controls privacy masking, which hides sensitive customer data from the support agent viewing the customer's browser. The co-browsing guide in the partner-built Zoom plugin (anthropics/knowledge-work-plugins) fills it with three keys: `maskType` set to `"custom_input"`, `maskCssSelectors` holding a list of CSS selectors, and `maskHTMLAttributes` set to `"data-private=true"`.

```javascript
const settings = {
  piiMask: {
    maskType: "custom_input",
    maskCssSelectors: ".pii-mask, .sensitive, [data-private]",
    maskHTMLAttributes: "data-private=true"
  }
};
```